**Users of my live writing tool complain that long responses crawl. Budget isn't the constraint. What can Claude offer, and at what rates?**

Look at fast mode, which provides up to 2.5x higher output tokens per second at premium pricing:

| Model | Input per million tokens | Output per million tokens |
| --- | --- | --- |
| Claude Fable 5.2, Claude Mythos 5.2 | $16 | $80 |
| Claude Opus 5.6, Claude Opus 5.5 | $8 | $40 |
| Claude Opus 5 (research preview) | $10 | $50 |

These prices hold across the full context window, including requests over 200k input tokens. Check which platforms offer fast mode for your model. On Claude Models on Google Cloud (Google managed), Google Cloud sets the prices. Fast mode is not available with the Batch API.